**On-demand compaction in the Claude API: the basic idea**

On-demand compaction is a beta feature of the Claude API that puts the timing of conversation summarization under the application's control. At a moment the application picks, it sends a single request that includes the `compaction` parameter, and Claude answers with a summary where a reply would normally be.

That request is not one of the conversation's turns. The application puts the conversation, as it currently stands, into `messages` and adds `"compaction": {"type": "summarize"}`. What comes back is exactly one content block. Its `type` is `"compaction"`, its `content` field carries the summary as text a person can read, and its `signature` field carries a signature. Future requests have to include this block unaltered.

After that exchange, the block stands in for the messages it covers. Suppose a conversation has four messages: user 1, assistant 1, user 2 and assistant 2. The application sends all four in a compaction request and receives the block. Its next request opens `messages` with the block, drops those four messages, and places user 3 after the block. Claude gets the summary in the position that the removed messages used to occupy.

Since the feature is in beta, requests opt in with the header value `compact-2026-09-04`. The header belongs on the request that asks for the summary, and it is also needed on each later request that carries the signed block. In the example, both the four-message request and the request containing user 3 send it.